An IT administrator at a radio station gets a message from a presenter. The presenter has held a speech-to-text account for a long time, but the cell that converts recordings to text ends in an error, so no questions get generated for tomorrow's show.

The presenter is running the Claude Cookbook's Deepgram notebook (Python, published April 10, 2024), where Deepgram transcribes the audio and Claude suggests interview questions from the transcript. For someone who is already a Deepgram user, the notebook names the two most common fixes for an error in the transcription cell. One is to update the installed `deepgram-sdk` package, which the notebook's own install line does:

```python
%pip install deepgram-sdk --upgrade
```

The other is to check how many credits are left in the Deepgram account. The administrator tries both and then reruns the transcription cell with Shift+Enter.